**My understanding is that data has to be cleaned and in one tidy table before AI can do anything with it. True?**

Not according to Claude Academy's AI Fluency for Scientists (beta). The course says AI can work with data that is unorganized, unclean or qualitative, can cope with very large volumes, and can reconcile data of different kinds. This matters because many research questions depend on data stored in separate places. Joining those sources manually is possible, but it is slow enough that the questions frequently never get answered. The course has you try this in Claude by combining two very different open datasets, and then check a known data point in the result.